**A colleague told me B12's Website Generator only makes plain brochure websites and can't do web apps. Is that right?**

That doesn't match how B12's plugin is described. The Claude marketplace listing for Website Generator by B12 refers to the tool as the Website Generator MCP and says it lets users create either a website or a web app using AI. In the listing's words, the result is "professional, engaging, and user-friendly," and it can be created in seconds. Those quality and speed descriptions are the listing's own claims, and the same page also advertises building a site or app "in minutes." Web apps are named explicitly alongside websites in both places.